**Sharing a working technique with Claude across the organization**

Suppose Claude finds a Datadog query pattern that works in one Slack thread, and you want it used beyond that channel. You don't need to be an Owner to propose it: send `@Claude that worked. Open a PR to the skills repo so this query pattern is part of the Datadog skill.` Org-wide knowledge about tools and processes lives, for Claude Tag, in a skill in the org's plugin marketplace. Adding one is an organization Owner's job, and it then applies in each workspace and channel where it has been added.